An IT administrator at a property management firm keeps an inventory of the tools that staff add and the addresses that those tools reach. A leasing agent has asked to add the AI CRM by MakeBox plugin from the Claude marketplace, and the administrator wants to fill in the row for it. The plugin's listing gives the answer under what is included: there is a connector called Makebox Crm, and it connects to `mcp.makebox.ai`. The administrator records the connector name as Makebox Crm and the address as `mcp.makebox.ai`. This fits the purpose of the plugin, which is to work with an authorized CRM (customer relationship management) location through MakeBox MCP.